A man enrolled in a drug study mentions at check-in that his wife is expecting. The clinic's research assistant is not sure this is reportable, since the wife never joined the trial.

It is reportable under the pregnancy subsection (8.3.9) drafted by Anthropic's clinical-trial-protocol skill, which covers pregnancies in female participants and in partners of male participants. Both are reported to the sponsor within 24 hours of awareness, and male participants must report if their partner becomes pregnant during the study.

For women of childbearing potential (WOCBP), detection follows the Schedule of Activities: a serum β-hCG test at screening and urine pregnancy tests at subsequent visits. Participants also self-report any missed menstrual period or suspected pregnancy immediately. The pregnancy report form records the estimated date of conception, the estimated due date and the pregnancy test result. These are preliminary protocol terms, not medical or regulatory advice.